A small software company has one person, Priya, covering the support inbox. Each morning she faces new messages and has to work out what kind of problem each one is, how urgent it is and who should take it.

The ticket-triage skill was written for this job. It belongs to the customer-support plugin in Anthropic's GitHub repository anthropics/knowledge-work-plugins. Given an incoming support ticket or customer issue, it categorizes, prioritizes and routes it, and it produces a structured triage assessment together with a suggested initial response to the customer.

The plugin is designed primarily for Cowork, Anthropic's agentic desktop application, and also works in Claude Code. Priya can install it with two commands:

```
claude plugin marketplace add anthropics/knowledge-work-plugins
claude plugin install customer-support@knowledge-work-plugins
```